FORMS.md, the form-filling guide in the research-agent demo's pdf skill (anthropics/claude-agent-sdk-demos), has specific guidance for checkboxes on PDFs without fillable fields. Claude is to look for small square boxes (□), which are the actual targets and may be to the left or right of their labels. Its example is:

```
Are you a US citizen? Yes □  No □
```

The entry bounding box should cover only the small square, and not label text such as "Yes" or "No".